**Seeing archived vault credentials in Terraform**

Archived credentials are left out by default when the Anthropic Terraform provider (public beta) lists what a vault contains. A configuration that needs to see them has to ask for them explicitly. The switch for this on the `anthropic_beta_vault_credentials` data source is the optional Boolean `include_archived`, whose value is `false` unless it is set otherwise.

```hcl
data "anthropic_beta_vault_credentials" "with_archived" {
  vault_id         = var.vault_id
  include_archived = true # defaults to false
}
```